**An approval check has to cover every kind of tool call**

An approval loop that looks at only one event type will miss some waiting calls in Claude Managed Agents (beta `managed-agents-2026-04-01`). Approval pauses can also affect calls to MCP tools and calls to custom tools, the ones a client runs itself. Whatever its kind, a paused call stays put until the client replies with `user.tool_confirmation`. A raw HTTP handler should therefore test for `"evaluated_permission": "ask"` on all three tool-use events: `agent.custom_tool_use`, `agent.mcp_tool_use` and `agent.tool_use`.